Temporary errors, a rate limit being one example, don't immediately end a scheduled run on self-hosted Claude Managed Agents. The server tries the run again every 2 minutes and keeps doing so for up to an hour. An exception covers frequent schedules: a scheduled deployment (an agent run at set times) that runs more often than hourly receives no retries at all.